Tool choice on Claude Sonnet 5.6 accepts two values in the Messages API: `auto` and `none`. The other two values, `any` and `tool`, are forced tool use, and a request that sends either of them can return a 400 error. Code being migrated to Claude Sonnet 5.6 that relies on `any` or `tool` needs an alternative to forced tool use in their place.